**Q: Databases on AWS plugin: which parts are local, which go out to the network?**

The Claude marketplace listing for Databases on AWS labels three of the plugin's components by where they run or connect. Two of them, Aurora Dsql and Cloudwatch, are each marked "Runs on your computer." The third, Awsknowledge, is marked as connecting to a remote host:

```
knowledge-mcp.global.api.aws
```

So by the listing's labels, Aurora Dsql and Cloudwatch are the pair that run on the user's own machine, while Awsknowledge is the one that is shown with an outside address that it connects to.